To pick a model for an app-building agent, one startup scored candidates on four things: following user instructions, building relatively complex applications, holding up over many rounds of tool calling and error correction in long conversations, and precision and recall with minimal hallucinations. Claude models ranked first and were therefore the best fit for the agent architecture, according to Marcus Lowe. Lowe co-founded the company that ran these structured evaluations, Anything, and gave this account in an Anthropic customer case study.